To place a firm ceiling on a Claude Messages API request that uses a fixed thinking budget, rely on `max_tokens`, because nothing else in the request is a hard limit. The thinking budget only gives the model something to aim at, and a supporting model like Claude Opus 4.5 can stop well before reaching it. That target is `budget_tokens`, part of extended thinking, a deprecated feature that Claude 4.7 and later models reject with a 400 error.